`authorization_token` authenticates a private repository mount in Claude Managed Agents (beta), including a mount made to load skills from `.claude/skills`. The field belongs to the session's `github_repository` resource and follows the personal access token flow used for any repository mount. The token must have access to the private repository. Java and PHP call the field `authorizationToken`, while C# and Go use `AuthorizationToken`. A Python resource entry looks like this:

```python
{
    "type": "github_repository",
    "url": "https://github.com/org/repo",
    "mount_path": "/workspace/repo",
    "authorization_token": "ghp_your_github_token",
}
```